Shop Pay, Shopify's wallet, is disconnected from Claude Duet in three steps:

1. In Claude Duet, select your Claude Duet avatar.
2. Select payments, then choose Shop Pay.
3. Select "Disconnect".

The whole process takes place inside Claude Duet, which is a research preview for Pro and Max plans in the US and the only product where Shop Pay is available for now.